Arbitrary code execution, access to sensitive files and external transmission of data are all things a malicious Skill can direct Claude to carry out. Given those stakes, adding a Skill warrants as much scrutiny as putting new software on a production system. The resulting rule for enterprise use of Agent Skills is that a full audit must come first whenever the Skill's origin is untrusted.